**My plan: loop on Claude's "bound to a different conversation" error, deleting whichever thinking block it points at, until the request passes. Any better way?**

Yes, clear them in one pass. Deleting only the named block makes the Claude API return the same 400 for the next invalid block. The manual cleanup goes like this:

1. Delete the named block plus every `thinking` and `redacted_thinking` block that follows it.
2. If the history contains `role: "system"` messages, or two messages of the same role in a row, delete every `thinking` and `redacted_thinking` block instead, because the position in the error can be lower than your array index.
3. Keep all other blocks and send the request again.

Never put the deleted blocks back into the conversation afterward.